Legacy status in the Claude Enterprise Analytics API applies only to the cost and usage report endpoints under `/v1/organizations/analytics/`: `usage_report`, `cost_report`, `user_usage_report`, and `user_cost_report`. All four remain supported. New integrations should be built on the Usage and Cost Analytics API, and existing ones can be migrated to it. The rest of the Claude Enterprise Analytics API's endpoints are not legacy.